**The wait tool entry: required by history, not by activity**

The wait tool entry (type `wait_20261101`) is mandatory in a Claude API request whose `messages` hold a running result (`"status": "running"`) or a late result (one sent afterward for an earlier call). The requirement stays after every call has ended. Put the entry in `tools` on the conversation's first request, and repeat it on each later request that sends `tools`. Introducing it midway modifies `tools`, with effects on prompt caching and preserved thinking.